**Is `actor` in an Inference hooks frame a fixed shape?**

No. It is a union discriminated on `type`. Today Anthropic sends only `"user"`, but new kinds can appear, and your AI security server (the Claude Enterprise verdict endpoint) must ignore them. A future kind promises nothing except the `type` field. Labels follow the same rule: when a label's `type` is unrecognized, only `type` is sure to exist.

Branch on `type` before reading anything else, as in this Python helper:

```python
def known_actor(actor: dict) -> dict | None:
    if actor["type"] == "user":
        return actor
    return None  # new kind: ignore it, don't reject the request
```